Farid, an IT manager at an architecture firm, learns that some Claude Code plugins install themselves by running a command on the employee's laptop, a command written by whoever publishes the marketplace. He wants that method off everywhere.

This is the `command` plugin source, and the Boolean `disableCommandPluginSources` blocks it. The setting requires Claude Code v2.1.229 or later and works only in managed settings. Farid deploys it in `managed-settings.json`:

```json
{
  "disableCommandPluginSources": true
}
```

With `true`, Claude Code doesn't run the marketplace-declared command and doesn't install or update command-sourced plugins. It also stops loading already installed ones in terminal sessions, so employees who rely on such a plugin will lose it there. A value of `false` explicitly allows command-sourced plugins, and when the key is unset Claude Code follows the `allowManagedHooksOnly` setting.